Sometimes a single status word is too little, and a back end wants the individual connections between a customer's user profile and the app. The Claude Platform OAuth beta returns them with the status check, `GET /v1/user_profiles/{id}`, and does so whether the profile is `connected`, `disconnected` or `not_connected`. The cap is 100 entries. Check `truncated` before treating the result as complete, because it signals that connections might be missing. The list itself is `oauth_connections.data`.